**Troubleshooting: self-hosted Managed Agents queues and stops**

These entries apply to self-hosted environments in Claude Managed Agents (beta), where your workers claim work items from a queue.

**`pending` in the queue statistics stays above zero.**
This field counts items that a worker claimed but hasn't acknowledged. Worker helpers acknowledge before processing, so near zero is normal. A value that holds above zero suggests a worker stalled between the two steps. Check `oldest_queued_at` too: it includes claimed, unacknowledged items, so it tells you how long the oldest queued item has waited.

**A Go monitor fails to parse `OldestQueuedAt`.**
When no item is waiting or unacknowledged, there is no timestamp. The Go SDK returns `""` in that case. Python and Rust return `None`, Ruby `nil`, Java `Optional.empty()`, and raw JSON `null`. Handle the empty case before parsing.

**A custom tool keeps running after the session was stopped.**
On a Python SDK worker, synchronous tools defined with `@beta_tool` can't be canceled. The worker waits for them for at most 150 seconds altogether, then posts an error result for each unfinished call and leaves the tool running. Retrying with `force=True` marks the work item `stopped` at once but doesn't shorten the tool call, since the worker sees a stop only on its next heartbeat.

**List Work Items rejects the key that works for stop.**
That endpoint doesn't accept the organization API key. Authenticate with `Authorization: Bearer $ANTHROPIC_ENVIRONMENT_KEY`, then copy the ID you find into `ANTHROPIC_WORK_ID`, which operations tooling doesn't receive automatically.